A museum is cataloguing hundreds of scanned object records with an agent that breaks the job into many pieces. The pieces call a collection-lookup tool that the museum's developer hosts. His client was written to respond only after seeing an idle status that says action is required.

That trigger is wrong for this job. The agent uses dynamic workflows in Claude Managed Agents (beta), where a workflow run handles work with many pieces in its own threads. Those threads cross-post their tool calls to the primary thread, just as subagents do, so the calls show up on the session stream. The client answers them as each event arrives, without waiting for a `requires_action` idle.

For the lookup tool he sends `user.custom_tool_result` with the call's `custom_tool_use_id`. For a call paused for approval he sends `user.tool_confirmation` with `tool_use_id`. The server routes each reply by that id.